Keeping a Claude Code plugin's user-managed settings out of git calls for two `.gitignore` entries:

```gitignore
.claude/*.local.md
.claude/*.local.json
```

The first line matches settings files such as `.claude/my-plugin.local.md`. Both entries should always be added, and the plugin's README should mention them. That instruction is one of the best practices listed by the plugin-settings skill in the plugin-dev plugin (anthropics/claude-plugins-official).